**Lifetime of a process left in the background**

Background processes, meaning processes that a call leaves behind in the background, follow three rules in a Claude Managed Agents cloud environment with async tools (beta):

- They don't keep the thread `running`.
- They can outlive the call's timeout or an interrupt.
- They can stop when the sandbox gets no calls for a few minutes, and an open script doesn't prevent that.